**`ToolOutcome.held` in commerce-agents**

`ToolOutcome.held`, defined in `commerce_common/streaming.py` of the anthropics/commerce-agents repository, is how the reference shopping and merchant agents represent a tool call that a gate has held. A gate is a check in code on a tool call, such as the rule that a cart write accepts only product ids the session has already seen. The held call comes back as a normal tool result, and that result names the gate that stopped it. On the host side, the `tool_result` event for such a call carries:

```
status: blocked
```